**`CREW_RUNTIME=managed`**

`CREW_RUNTIME=managed` is the setting that runs the pr-review-crew quickstart from anthropics/claude-quickstarts with its model loop on Claude Managed Agents. The crew of review agents is the same one the default runtime uses.

```bash
CREW_RUNTIME=managed
```

The README calls this an adapter, and its code is in `managed.py` and `managed_tools.py`. Every tool still runs in your own job, so the setup that the default requires is needed here too. The adapter's search tools use `ripgrep`, which must also be installed.